Two runs of one unchanged setup over the same eval tasks can still land apart, both in how many seconds they take and in how well they score. That gap is the noise. To capture it for a Claude API workload, the current setup goes through the tasks twice, side by side, with no proposed change included. This step is the baseline run, and a measured latency search performs it first so that its decision rules can be written with figures filled in.